Google's consent screen might appear when you open the Claude Console for Claude Models on Google Cloud (Anthropic managed), asking you to allow the Console. Choose the Google account that you use in the Google Cloud console. Google may also display a checkbox labeled **See, create, edit, and delete your Anthropic-managed Claude Platform resources**. If it does, select it and then click **Continue**. Leaving it unselected means the Claude Console can't connect, and it asks you to try again.